Six skills divide up the Jotform work in one Claude marketplace plugin. Making a new form goes to create-form, changing one to edit-form, showing one to display-form and finding forms to list-forms. Individual responses are shown by list-submissions, and questions about what people answered go to analyze-submissions. The plugin whose listing shows these six as included is Form Creator.